**Q: Set `CLAUDE_STREAM_IDLE_TIMEOUT_MS` to "60000" in the TypeScript Agent SDK. Stalled streams aren't aborted after a minute. Why?**

The value is clamped. `CLAUDE_STREAM_IDLE_TIMEOUT_MS` is the idle time for Claude Code's stream watchdog, which aborts a request when headers have arrived but the response body stops streaming. It defaults to `300000` milliseconds, and `300000` is also its minimum. Your `60000` falls below that floor, so the watchdog uses `300000` instead.

The variable can be raised, for example:

```typescript
options: { env: { ...process.env, CLAUDE_STREAM_IDLE_TIMEOUT_MS: "600000" } }
```

Raising it has a side effect on Claude Code v2.1.257 or later. While the stream watchdog is on, the default for the subagent stall watchdog, `CLAUDE_ASYNC_AGENT_STALL_TIMEOUT_MS`, is this value plus 5 minutes, so that default rises too.